A new hire named Sipho received the company handbook in Claude Docs and can read it but not change it. A benefits table runs off the side of his screen, a welcome clip is waiting to be played, and he doesn't use a mouse.

In a doc he can only view, the Tab key does the traveling. It moves between links in the text, mentions of a doc tab (one of a doc's own tabs) or another doc, video play buttons and any wide table. Reaching a wide table lets him scroll it with the arrow keys.

Tab also stops on the buttons beside headings that collapse or expand a section, if the doc has them. Each one appears when focus reaches it. Return (Enter on Windows) or Space on a heading's button collapses or expands its section.